While drafting help-center articles, a writer at a restaurant-scheduling company gets stuck on one line: who holds a customer's retained conversations with the shift assistant? The assistant runs on Claude through Amazon Bedrock, and only a few large chains have Enterprise Frontier Safeguards (EFS).

The answer depends on EFS. For a chain that has it, retained prompts and responses stay in storage that the customer controls. For a restaurant without it, Amazon stores and reviews any requests that are retained. These customers have no Bedrock project, and the company sends only their user profile ID, which identifies them to Anthropic.

The same applies after a change in status: once an end customer leaves EFS or loses approval, Amazon stores and reviews that customer's retained requests.